**How `strictKnownMarketplaces` matches sources**

`strictKnownMarketplaces` is the allowlist of plugin marketplaces that administrators write for Claude Code. Each entry is a marketplace source, and what it allows depends on its type. A `github` entry allows the same `repo`, `ref`, and `path`, and its `repo` may be `owner/*`. A `git` entry allows the same URL, `ref`, and `path`. A `url` entry allows the same URL. A `file` or `directory` entry allows the same path. An entry using the wildcard looks like this:

```json
{ "source": "github", "repo": "owner/*" }
```